# Planning a two-phase agent on the TypeScript tool runner

Suppose an agent on Claude Sonnet 5.6 first researches a bug with read-only tools and then fixes it with editing tools. The loop uses the beta tool runner from `@anthropic-ai/sdk` 1.2.0.

That release ships the message thread helper, so the runner uses a message thread without being asked, on platforms that support threads. A message thread is a beta Messages API feature in which the server holds the conversation briefly and each turn uploads only new messages. The catch for this agent is that a thread fixes `system` and `tools` for all its turns, so replacing the tool list inside one run won't work.

**Option A: one runner per phase.** End the research runner and create a second runner with the editing tools, which starts a new thread. If the research conversation goes into that runner, its `thinking` and `redacted_thinking` blocks are no longer valid. This applies to Claude Sonnet 5.6 and Claude Sonnet 5.5, Claude Opus 5.6 and Claude Opus 5.5, Claude Haiku 5.5, Claude Fable 5.2 and Claude Fable 5.1, and Claude Mythos 5.2 and Claude Mythos 5.1. The create request can return a 400. Omit every such block, and accept that Claude Sonnet 5.6 then answers without its earlier reasoning.

**Option B: one runner, no thread.** Turn the thread off at creation:

```typescript
toolRunner({ ..., thread: false })
```

Python spells this `tool_runner(..., thread=False)`. Without a thread, each turn sends the whole conversation.

A refused thread needs no extra code under Option A. The runner's thread uses `continue_unthreaded`: on a `thread_unsupported_request` error, it sends that turn again without `thread` and leaves the field off for the rest of the run.